A robotics lab reaches its git server through a custom SSH script named in `~/.gitconfig`, and the automated clone and snapshot scripts have started ignoring it. The lab runs Claude Code cloud sessions on a self-hosted runner (public beta on Team and Enterprise plans). On v2.1.280 or later, git in the runner's `checkout` and `post-session` lifecycle hooks ignores `core.sshCommand` and `core.askPass` from configuration files.

Set the equivalents in the runner's environment instead. `GIT_SSH_COMMAND` selects your SSH command, and `GIT_ASKPASS` selects a credential prompt program:

```bash
export GIT_SSH_COMMAND=/opt/lab/git-ssh
export GIT_ASKPASS=/opt/lab/git-askpass
```

Sessions inherit the runner's environment, so both variables also reach the session's own git. Don't put a credential in either one.